Request IDs and distributed tracing are the first two tiers of traceability, the linking of agent actions to their triggering events, in Anthropic's guide "Zero Trust for AI agents". At Foundation, a unique identifier is generated for each user request, propagated through all resulting agent actions, and used to filter logs by request chain. At Enterprise, distributed tracing spans multi-agent workflows: OpenTelemetry or similar standards provide cross-agent tracing, timing and dependency information is captured, and request flows are visualized across agent boundaries.